**Q: New to this. If I GET a telemetry destination from the Claude API, do I get my trace data back?**

**A:** You get a description of the destination, not the spans themselves. `GET /v1/organizations/telemetry_destinations/{destination_id}` returns a `TelemetryDestination` object, which represents an OpenTelemetry destination. That object covers four things:

- the OTLP/HTTP endpoint that deliveries are sent to
- the request headers that accompany every delivery to that endpoint
- what the exported spans contain
- which workspaces the destination covers

The same call also shows the destination's state and its most recent delivery results, so it is the one to use for inspecting how an export is set up and how it has been doing.